**I cloned Anthropic's cwc-workshops repo, went into building-blocks, and the first script dies with `authentication_error`. What did I break?**

Probably nothing in the code. The troubleshooting notes for the building-blocks code-along, part of Anthropic's Code with Claude workshop materials, give one cause for `authentication_error`: your API key isn't exported in the shell you are running from. The programs need the `ANTHROPIC_API_KEY` environment variable, so set it in that same shell and run the setup check:

```bash
export ANTHROPIC_API_KEY=<your workshop key>
python check.py
```

When the setup is correct, `check.py` prints three lines starting with `ok`, and if something is wrong it tells you what to do. After that, run the step that failed again.